**`files.export` targets for Google Docs**

The Google Drive API v3 reference in the google-drive-api skill, part of the google-drive plugin in Anthropic's claude-tag-plugins repository, lists nine formats that `files.export` can produce from a Google Doc (MIME type ending in `apps.document`):

```
text/plain
text/markdown
text/html
application/zip          (HTML)
application/rtf
application/pdf
application/epub+zip
application/vnd.oasis.opendocument.text
application/vnd.openxmlformats-officedocument.wordprocessingml.document   (.docx)
```

The chosen value goes in the required `mimeType` parameter of `GET /files/{fileId}/export`. The `application/zip` target holds HTML, and the last entry yields a .docx file.